**Why can't I share my Claude Code session, and why did a link my colleague sent me stop working?**

Sharing a Claude Code cloud session or Remote Control session by link can be blocked in two ways. Your organization may have turned sharing off, or the server may refuse that particular session. The first block comes from an organization setting, while the second concerns only the one session you are trying to share.

Your colleague's link is a separate problem. A share link that opened fine at first can stop opening later, so a successful share doesn't guarantee lasting access. Causes include the session going back to **Private**, missing repository access, a plan change, or the session being deleted.